The TypeScript SDK worker for self-hosted Claude Managed Agents (beta) needs Node.js 22 or later, plus `unzip` and `tar` on the `PATH`. The Python and Go SDK workers require no additional binaries, because those SDKs extract archives with their standard libraries. These points come on top of the requirement shared by all workers: a Linux or macOS host with `/bin/bash` at that exact path.